The User profiles page in the Claude Console lists **Requests**, **Tokens**, and **Your spend** for each customer's user profile. After you move a customer from their own API key to Linked billing (Claude Platform OAuth, beta), the requests billed to them count toward their profile's **Requests** figure. **Your spend**, which measures your own cost for the profile's requests, gains nothing from them.